**If I kick off a long Claude Code job and then go offline, does it die? Is there a way to avoid that?**

Use Claude Code on the web. You open claude.ai/code in your browser and start a cloud session, and that session keeps running when you disconnect. The work happens in the cloud, which Anthropic manages by default, so it doesn't depend on your connection staying up. This suits long-running tasks that need little steering and anything that should continue while you're offline. Organizations on Team and Enterprise plans whose cloud sessions must run inside their own network can deploy runners and use self-hosted environments.